**Q: Suppose a `siege` run proves its goal, raises it to something stronger, and the stronger one doesn't hold up. What is the main claim of `proof.md` then?**

The DRAFT BRIEF of the math-proof plugin's `siege` skill, which instructs the judge sub-agent writing `proof.md`, has a fallback rule with two conditions. First, the newest [GOAL] line in the claims ledger is either not PROVED, or it is PROVED but not certified by two [AUDIT] lines and its written proof does not survive the judge's own check. Second, the ledger holds, in force, a PROVED [GOAL] line for a different claim, meaning a goal that was reached and then raised. When both hold, that proved goal becomes the main claim of `proof.md`. If there are several such goals, the most recent is used.